**Sending a long `actor_ids[]` list to the Compliance API**

A script that passes many `actor_ids[]` values to the Claude for Government Compliance API must divide them among several requests so that each URL stays within 8 KiB and each query string holds at most 256 parameters. Going over either limit makes the gateway API answer `414`. This breaking rule shipped in release 2026.11.06.1, alongside another breaking limit: 1 MiB for any Admin Console request that isn't a plugin upload.